After approving access on her issue tracker's login page, QA tester Amara landed back in Claude and got pulled into a meeting. An hour later she can't remember whether the setup finished, and she is tempted to run through it again just in case.

A quick check settles it. A connector links Claude to an outside service, and the ones a user has added are listed at https://claude.ai/customize/connectors/yours. Once sign-in finishes and the user is back in Claude, a successfully connected connector appears in that list with no **Connect** button. Amara opens the page and looks for her tracker. Its entry is there and shows no **Connect** button, so the connection went through and she doesn't need to repeat the sign-in.